**Does mail that Claude sends from my personal Outlook account get marked as coming from an AI?**

Yes. With a personal Microsoft account connected through the Microsoft 365 connector, emails that Claude sends, forwards, or drafts include a header identifying them as agent-initiated. Two things are left untagged: drafts that Claude didn't create, and calendar invitations. So if you ask Claude to forward a message, the forwarded email carries the header, while an invitation that Claude sends to meeting attendees does not. Personal accounts, such as Outlook.com, Hotmail, Live, or MSN, can be connected on Free, Pro, Max, and Ultra plans.